Onboarding pages at a design agency have gone stale, and the office manager who owns them wants help finding the old pages, reading them, revising them and adding a new one for this year's hires. All of them live in Confluence.

Four Confluence tools appear in the listing for the Atlassian connector for Claude, which is Atlassian's Rovo MCP Server:

```
getConfluenceContent
createConfluenceContent
updateConfluenceContent
searchConfluence
```

The names line up with her four tasks: search, get, update and create. Confluence tools are among the core set that Claude sees directly, without needing to discover them on demand. Whether write operations are available depends on her organization admin's Rovo MCP server settings, and anything done runs with her existing Atlassian permissions.